# Decision guide: restoring IAM roles for an EFS bucket on Amazon S3

With customer-owned storage in Enterprise Frontier Safeguards (EFS), a beta feature of Claude Platform, Anthropic reaches your Amazon S3 bucket through IAM roles in your setup. If something removed that access, one rule covers every case: the roles must come back exactly as they were. The route depends on how the bucket was set up.

| Setup method | What to do | When to contact your Anthropic account team |
| --- | --- | --- |
| CloudFormation | Leave the stack alone | At once, in every case |
| Terraform | Rerun the apply command from the header of the bucket's Terraform file | At once, if the original folder is gone |
| Your own tooling | Create the roles again | If you didn't keep the file from the **Connect storage** dialog |

**CloudFormation** has no self-service repair. Deleting the stack, updating it, and creating a second stack for the same bucket are all off limits.

**Terraform** repair means repeating the original run faithfully. Use the same folder as before, the same region, and the same values.

**Your own tooling** needs three things to match: the role names, the trust policies, and the permissions. The names are those you used before, and the trust policies and permissions are in the file that the **Connect storage** dialog provided.

One more check applies before you begin. Some setups have roles with fixed names, such as `anthropic-efs-ingest`. If yours does, restore that same setup by the route above, and consult the file you actually deployed as your reference. Don't move the bucket to a different setup file during the repair.